Two session-creation bodies for Claude Managed Agents (beta `managed-agents-2026-04-01`) can name the same agent, `agent_abc123`, in slightly different ways. They agree on `"environment_id": "env_abc123"` and on `"async_tools": {"type": "enabled"}`. The body that caps spending with a `budget` gives just the type and ID, `{"type": "agent", "id": "agent_abc123"}`. The body that mounts a GitHub repository appends `"version": 1` to those keys. Each shape is a value for the `agent` field of `POST https://api.anthropic.com/v1/sessions`.